In a preserved-thinking diagnosis on the Claude API, `rolling_truncation` (kind `blocks_removed`) points to a sliding window that dropped the oldest turns whole, as this Python slice does:

```python
messages[-N:]
```

The remaining `thinking` blocks fail the prefix check because the conversation before them changed. No client-side form keeps that thinking unless the `compact-2026-09-04` beta is in use. With the beta, on-demand compaction keeps it, provided the window summarizes the old turns rather than only dropping them.